Three product squads at a furniture retailer share one Claude integration, and the backend lead has been tracking their consumption in a hand-edited spreadsheet. She wants to separate the squads, cap spending and pull numbers from code.

Her team uses Claude Models on Google Cloud (Anthropic managed), the Claude API run by Anthropic and reached through a Google Cloud project. It offers administration features for each of these goals. Workspaces can be managed in the Claude Console and through the Admin API. Organization and workspace spend limits are set in the Claude Console. For reporting, there is the Usage and Cost Analytics API (beta) and the legacy Usage and Cost API, where only the usage endpoint is available. The Rate Limits API is for reading limits. If the retailer later attributes usage to its own end customers, user profiles for end-customer attribution are available too.